**Two uses of Claude at Matillion, compared**

Anthropic's case study of Matillion, a data integration platform company, reports results from two separate uses of Claude. One is Maia, the Claude-powered assistant that Matillion offers to customers for data pipeline work. The other is Claude Code, which Matillion's own developers use. The headline numbers come from different people and measure different things.

| | Maia | Claude Code |
|---|---|---|
| Users | Matillion's customers | 80% of Matillion's developers |
| Work measured | Sophisticated data transformations | Time spent on pull requests |
| Result | 40 hours cut to 1 hour (40x faster) | 41% average reduction |
| Basis | One customer's experience | Matillion's internal surveys |

The 40x figure describes a single customer's pipeline creation, while the 41% figure is an average that developers reported about themselves.

Each use also comes with a qualitative account. For Maia, it is from a customer: Ammad Baig, Director of Enterprise Data & AI Services at Precision Medicine Group, said the assistant covers work from legacy ETL migrations through to production-ready pipelines at machine speed, "with logic quality we can trust." He added, "It's fundamentally accelerating our workflow while reducing manual overhead."

For Claude Code, the case study describes a multiplier effect on how work was distributed inside Matillion. Tasks that used to be assigned to senior developers were handled by juniors. The seniors, in turn, tackled work that previously only veteran technical leads could manage.